**If I tell Claude in a task to check back with me in an hour, does it actually do that? And what if I've closed the app by then?**

It does, where the feature is available. Claude Desktop v20.12914.0 (2026-12-31) added reminders in tasks on the user's computer for third-party (3P) deployments that allow scheduled tasks. Ask Claude to remind you or to check back later, and it goes on in the same task at that time.

The reminder can come late in three cases: Claude is still working in that task, it is waiting for an answer there, or Claude Desktop is closed. If you close the app, Claude follows up later than the time you asked for.